After a conveyor fault, a technician wonders why Claude handed her text to enter herself when the plant's Limble maintenance system is already connected. The access-ladder reference in the `custom-connector` skill of Anthropic's Claude for Manufacturing plugin gives the reason: write scope for closing out or updating work orders isn't confirmed in Limble's public setup guide. The connection to Limble's hosted MCP server, the vendor's own connector at `mcp.limblecmms.com`, should therefore be planned as read-only, and that ceiling should be stated up front. This is why the plugin's `breakdown-diagnosis` skill produces a draft that the technician applies rather than updating the ticket itself. She takes the draft and makes the update in Limble. If write access turns out to be available, the reference treats that as an upgrade, not a redesign.